To show a full-page Zoom meeting using script tags alone, a page includes `react.min.js`, `react-dom.min.js`, `redux.min.js`, `redux-thunk.min.js` and `lodash.min.js` from the `lib/vendor/` folder of `https://source.zoom.us/3.1.6/`, followed by the meeting script itself.

```html
<script src="https://source.zoom.us/3.1.6/lib/vendor/react.min.js"></script>
<script src="https://source.zoom.us/3.1.6/lib/vendor/react-dom.min.js"></script>
<script src="https://source.zoom.us/3.1.6/lib/vendor/redux.min.js"></script>
<script src="https://source.zoom.us/3.1.6/lib/vendor/redux-thunk.min.js"></script>
<script src="https://source.zoom.us/3.1.6/lib/vendor/lodash.min.js"></script>
<script src="https://source.zoom.us/3.1.6/zoom-meeting-3.1.6.min.js"></script>
```

This is how the Zoom plugin for Claude, in its Meeting SDK web reference, installs Client View of the Zoom Meeting SDK for Web from the CDN.